An agent developer who copies a history-pruning recipe from Anthropic's cookbook or cost guide should not assume that every edit it makes is valid on the Claude API. Those client-side recipes leave preserved thinking out of account. The question of which conversation-history edits are allowed is governed elsewhere, and when a recipe and that reference point in different directions, the developer follows the reference: the Preserved thinking page.